Priya is a junior analyst at a boutique advisory firm, and her manager has handed her an empty spreadsheet template for a company's linked financial statements. She wonders whether Claude has something built for that job.

Anthropic's financial-services GitHub repository, called Claude for Financial Services, has a command for it. The financial-analysis vertical plugin, one of the repository's bundles of skills, slash commands and data connectors, defines the command in `commands/3-statement-model.md`. Its description reads "Fill out a 3-statement financial model template". The command instructs Claude to load the `3-statement-model` skill and then populate a 3-statement financial model.

The repository says that its agents draft analyst work product for review by a qualified professional and that nothing in it is investment, legal, tax or accounting advice. Priya still has to verify the filled model before it goes to her manager.